`choose-zoom-approach` is the skill that Claude is told to prefer first when a user might still need the Zoom Meeting SDK rather than the Zoom Video SDK UI Toolkit. The instruction appears at the top of `ui-toolkit/web`, the background reference on the prebuilt web toolkit in the partner-built Zoom plugin for Claude: "Prefer `choose-zoom-approach` first when the user might still need Meeting SDK instead."